At a ski-lodge booking company, the backend is written entirely in Ruby. The team wants Claude to call their own functions, such as checking which rooms are free, and someone proposes building the feature on the Agent SDK.

That plan doesn't work in Ruby for now: the Agent SDK is not yet available for the language. What the Anthropic Ruby SDK (the `anthropic` gem) does provide is support for the Claude API and a tool runner, its helper for working with tools. The tool runner is in beta, and it is reached through the client's beta namespace:

```ruby
client.beta.messages.tool_runner()
```

The path matters. Ordinary requests go through `client.messages.create`, while the tool runner sits under `client.beta.messages`. The booking team can stay in Ruby by using the tool runner, provided that they accept a beta feature.